Marcus is porting a script that tweaks a sales-reporting agent. It used to call `api.anthropic.com`; the company now wants it to go through AWS. He swapped the host name and left his API key line where it was.

That line has to change as well. The direct Claude API form of the Managed Agents Update Agent call authenticates with `Authorization: Bearer $ANTHROPIC_API_KEY`. The Claude Platform on AWS form uses AWS credentials and Signature Version 4 (SigV4) signing in its place. Marcus deletes the bearer header and writes:

```bash
--aws-sigv4 "aws:amz:$AWS_REGION:aws-external-anthropic" \
--user "$AWS_ACCESS_KEY_ID:$AWS_SECRET_ACCESS_KEY" \
-H "x-amz-security-token: $AWS_SESSION_TOKEN"
```

He also adds `anthropic-workspace-id: $ANTHROPIC_AWS_WORKSPACE_ID` to name the workspace. The version header and the beta header `anthropic-beta: managed-agents-2026-04-01` carry over from his old script unchanged.